**Architecture decision record: knowledge and live data for a Claude support chatbot**

**Context.** Suppose an insurer's Claude chatbot, built in Python with the Anthropic SDK and Streamlit, must answer from a large library of product material and also report a customer's current policy details. Placing that much static and dynamic context in each prompt can bring high costs, slower replies and collisions with the context window limit.

**Decision 1: use Retrieval Augmented Generation (RAG) for the library.** An embedding model, such as one from Voyage AI by MongoDB, turns the material into vector representations. Each customer query then pulls in only the information relevant to it, which reduces long context latency. For support systems with extensive context requirements, RAG has been shown to raise accuracy while lowering response times and API costs. Anthropic's RAG cookbook recipe provides a worked example.

**Decision 2: use tools for anything real-time.** Embedding-based retrieval is not sufficient for account balances or policy details. Tool use, in which Claude signals the application to run a function with arguments that Claude specifies, brings live data into answers. Looking up customer information, fetching order details and canceling an order for the customer are typical uses.

**Consequence for the interface.** Tool use blocks join the message list, so the history display has to skip them. The loop from Anthropic's customer support example does so:

```python
for message in st.session_state.messages[2:]:
    # ignore tool use blocks
    if isinstance(message["content"], str):
        with st.chat_message(message["role"]):
            st.markdown(message["content"])
```

The string test filters out tool blocks. The `[2:]` slice separately hides the first two entries, which are the task instructions and their acknowledgment.